**Exceptions to the setup component's renewal steps**

The setup component's renewal steps cover a Claude Enterprise MCP tunnel whose server certificate that component issues, and two kinds of install skip them. If you issue the server certificate, you renew it yourself. If the install is an added Docker Compose host that copies its certificate from the first host, never renew there. Renew on the first host when its certificate also needs it, and then copy the new certificate over.